**Briefing: where credits go in a QuickDesign video job**

All figures here are the estimates given in the QuickDesign skill's confirmation rules, published in anthropics/claude-plugins-community.

**The asymmetry.** The plan summary that Claude shows before generation (Gate 1) is free, and a wrong duration or resolution caught there saves 100%. A banana edit, meaning an edited reference image from a Nano Banana model, costs 12-48 credits, and catching bad framing or composition in it saves 50× downstream. A Seedance R2V (reference-to-video) run costs 400-600 credits and, if wrong, must be re-run for 2x the original cost.

**Model.** With several viable models, the skill recommends Seedance 2.0 R2V at about 480 credits per 12s, citing reference labels, an `audio_urls` voice lock and a 4-15s grid. Sora 2 i2v costs about 700 credits per 12s for 4/8/12s clips; its native audio is cleaner, but without `audio_urls` the voice drifts between segments. Kling 2.1 Standard is the cheapest, offers 5 or 10s only and has no reference grammar.

**Resolution.** Claude asks only when the brief left resolution unspecified and the cost multiplier is at least 2x. The options are 1080p (recommended, standard for UGC reels, about 480 credits per 12s segment), 720p (about 360 credits, with quality loss visible on large screens but fine for social-only use) and Auto, where Seedance picks from the reference image's aspect, usually 1080p.

**Pre-staging a product shot.** About 12-48 extra credits render avatar and product as one image, passed as a single `@Image1`. Both agent and user see it before paying for the 12s video, and mid-render drift is lower. This is the safer default for a new avatar with a new product, while direct multi-reference R2V suits repeat work with an avatar known to render cleanly. The plan summary states the path.